Before moving a company handbook to a new web address, an IT administrator wants to find every Claude Managed Agents deployment that fetches it, and to tell those apart from deployments that use an upload or pasted wording. The Anthropic Terraform provider's `anthropic_beta_deployments` data source separates these cases under `items.initial_events.user_message.content.document.source`, the source of a document's data.

`url.url` is the URL of the document to fetch, so that is the field she compares with the old address. `file.file_id` is the ID of a previously uploaded file. `text.data` is the plain text content. Each is a read-only String, and a fourth variant, `base64`, holds encoded data with a MIME type. The documents belong to user messages in `initial_events`, the events sent to each session immediately after creation.